An analytics engineer at a software company is preparing a Cowork usage dashboard and notices employee email addresses in the raw rows. She asks her admin whether they are supposed to be there and how they could be removed.

They are expected on her company's first-party Cowork deployment. Cowork monitoring, available on Team and Enterprise plans, exports OpenTelemetry events to the organization's collector, and on first-party deployments `user.email` is included in the event attributes. If that is a concern, the admin should configure the telemetry backend to filter or redact `user.email`.

Her cost breakdowns don't have to depend on the address: `cost_usd` from `api_request` events can be grouped by `user.account_uuid` or `organization.id` for per-user or per-team views. Third-party deployments behave differently. There, `user.email` is absent, and the `enduser.id` resource attribute identifies users.